A developer at a meal-kit company has a test script that runs past support tickets through Claude Haiku 5.5 (`claude-haiku-5-5`) and prints how many were labeled correctly and how many tokens each call used. After every prompt change the team stares at the numbers and argues about whether they are good.

The missing piece is a set of thresholds. On Claude Platform, a script that calls the Claude API can return the values needed to measure accuracy and cost per classification, but a proper evaluation also needs clear thresholds and benchmarks that define a good result. The developer should establish a target for each metric and compare every run against it. With those targets fixed, the team can tell impartially and at scale which routing method is best for them, and which changes would bring the classifier closer to their requirements.